A freight brokerage has an agent on Claude Haiku 5.5 that books ordinary loads without trouble but gets stuck on rare multi-border routes. Separately, it wants five years of carrier emails analyzed, far more text than one request can hold.

Anthropic measured a second Claude model in two shapes, and each matches one problem. An advisor is for a lower-cost model that stalls only on hard decisions. It can help only when the booking model consults it, so two checks come first: price the advisor's model alone at low effort, and measure the consult rate, meaning how often the advisor gets asked.

An orchestrator is for work that exceeds one context window. It splits the email archive and hands the parts to lower-cost models. Both multimodel levers are narrower than prompt caching, which should be turned on before either.